For moments when Claude needs call-graph context, find-references, go-to-definition, type info or compile errors on Java source, the MSApps Java LSP plugin in the Claude marketplace carries a dedicated skill. The phrases "jdtls" (short for the Eclipse JDT Language Server) and "Java LSP" are among the triggers given in its description, which groups these needs under the term semantic intelligence. That skill is named `java-lsp`.